**A TLS-inspecting proxy that blocks a git marketplace on Windows**

When a TLS-inspecting proxy issues a git server's certificate with no certificate revocation list (CRL) address, git on Windows can be left unable to check whether the certificate was revoked. A git plugin marketplace in Claude Desktop on 3P then fails to load with `CRYPT_E_NO_REVOCATION_CHECK (0x80092012)`. The proxy is only one possible cause of that failed check. Where it is the cause, the proxy can be set to issue certificates that carry a CRL address reachable from the devices.